**Parent company and subsidiary, two Anthropic organizations, linked together in the Verification Portal. That gives us 20 AWS accounts between us, correct?**

It gives you 10. By default you can link 10 accounts on each cloud (AWS accounts, Google Cloud projects, Azure subscriptions) so that Anthropic programs can apply where you use Claude. Organizations that are linked together in the Verification Portal, where organizations request Anthropic's programs, share that limit. If the parent links seven AWS accounts, the subsidiary has three left on AWS under the default. Each cloud is counted separately, so those AWS links don't reduce the 10 for Google Cloud or Azure. Once a limit is used up, the portal says "Account limit reached".